An invalid params error during a display mode request in Claude points to a mode name that the MCP Apps SDK doesn't define, for example `sidebar`. This outcome differs from a refusal. When Claude refuses a request, the promise resolves with the existing mode of the MCP App view (a rendered instance of the app's UI). With an undefined value, the promise rejects and returns no `mode` at all. Check the argument passed to `requestDisplayMode` against the values that the SDK defines: `inline`, `fullscreen`, and `pip`.